# Design note: gating Claude Tag behind a channel approval workflow

**Goal.** Claude should be on only in Slack channels that pass an internal approval. The Claude Tag API suits this, because an approval workflow can call it to turn Claude on in each channel it approves. The design assumes a Claude Enterprise plan, the only plan with access, and accepts that the API is in beta.

**One-time preparation in claude.ai.** An Owner opens the **Slack** page in Claude Tag settings and turns off the switch at the top of the **General** tab. The Owner leaves the switch at the top of Claude Tag settings alone: it is a separate control, and it would turn Claude off in approved channels as well. Next, the Owner resets every workspace and channel that has its own setting, since those would otherwise stay on.

**Per-approval step.** The workflow sends `POST https://api.anthropic.com/v1/organizations/claude_tag/slack_channels` with `enabled` set to `true`, then records the returned `id` (prefixed `slch_`) for later reads and changes. Retries need no special handling. Repeating setup for an existing channel applies the settings sent and hands back the same channel.

**Credentials.** The organization's primary owner is the sole person able to create the key, under **Organization settings > API**, with the `read:claude_tag` and `write:claude_tag` scopes. Because `write:claude_tag` also permits changing credentials and network access and deleting a channel's data, the design limits who holds the key.

**Known gaps.** These steps are not enough for one-to-one DMs, channels with guests, or shared channels. Each of those needs additional handling.